Each time a new dental clinic signs up for a scheduling assistant, the vendor's setup job creates a database, a subdomain, and a billing record. The developer hoped to add one more unattended step that issues the clinic its own Claude API key.

That step can't be automated with the Admin API. Key creation happens in the Claude Console, and the Admin API is limited to reading, renaming, and changing the status of keys that already exist. The setup job needs a manual checkpoint where someone creates the key in the Console and stores it for the clinic's deployment.

Surrounding work is still scriptable in a Claude Console organization. The Admin API manages workspaces and their members, and once the key exists the job can rename it to something meaningful, such as the clinic's name.